**Q: A teammate told me that pointing Claude Code at Opus 5.5 on Google Cloud's Agent Platform means nothing is stored. So I just change the model and I'm finished, yes?**

No, the model switch doesn't deliver zero data retention on its own. On Google Cloud's Agent Platform (formerly Vertex AI), requests to Claude Opus 5.5 can still be stored whenever either of two project settings is on for that model: data sharing, or **Enable advanced AI capabilities**. Both must be off in every location you use, for Opus 5.5 and any other model your sessions call, and your Anthropic account team has to confirm that zero data retention is in effect before you set Claude Code's model to `claude-opus-5-5`. If your project has Cyber Verification Program access, talk to your account team before changing either setting.